**Q: The hardware our Zoom app runs on has no browser, so a normal login redirect won't work. Is there another option, and do I have to switch anything on first?**

There is: Device Authorization, also called the Device Flow. The zoom-oauth skill in the partner-built Zoom plugin describes it as the flow for devices without browsers and gives Meeting SDK apps as an example. It has one listed prerequisite. You must enable the setting "Use App on Device", which is found under Features > Embed > Enable Meeting SDK. With that setting on, the flow runs in three steps: request a device code, have the user authorize the app, and poll for the token.